**Sales and go-to-market work on Claude**

Post-call tasks, scoring of conversations and opportunities, and customer relationship management (CRM) updates are automated by Attention, an AI sales agent platform in claude.com's Powered by Claude directory. AI-powered data enrichment and automated workflows for go-to-market (GTM) work are the focus of Clay, which calls itself a GTM development environment. A meeting assistant, a CRM and a knowledge base joined in one unified product describes the directory's AI-native CRM, Day.ai.